GSC (Search Console) Optimizer - Automations.app is a plugin listed in the Claude marketplace on claude.com, where it can be added to Claude. GSC stands for Google Search Console. The listing describes the plugin as a bundle of 12 technical Google Search Console optimizer skills. Their subjects are property mapping, authorized read queries, pagination, data freshness, filters, GA4 (Google Analytics 4) alignment, bulk export and report QA (quality assurance).